Credential deletion closes out the replacement of a Claude Enterprise MCP tunnel marked "This is a beta tunnel". It's repeated for each install of the old tunnel, with commands that don't name `mcp-tunnel-3`, the new install. For Helm, delete the old install's Secret, by default `mcp-tunnel` in the `mcp-tunnel` namespace. For Docker Compose, delete the old install's `data/` directory, giving its full path.